**Cache lifetime in the contextual retrieval workflow**

The prompt cache used in the Claude Cookbook contextual retrieval guide (published September 13, 2024) holds the full document that Claude reads while writing context for each chunk. The guide gave its lifetime as 5 minutes and called that plenty of time to process all chunks in a document. Because the chunks of one document are handled sequentially, the first request writes the document to the cache and the following requests read it from there within that window.